Tier 5 is the last of the five search tiers in the customer-research skill from Anthropic's customer-support plugin. Its label is "Inferred or Analogical", and Claude is directed to use it when direct sources don't yield answers. Three kinds of evidence fall under it: similar situations, meaning how similar questions were handled before; analogous customers, meaning what worked for comparable accounts; and general best practices, meaning industry standards and norms.